Aisha has joined the calls of a Model Context Protocol (MCP) working group for a few weeks and speaks up often, yet her name appears nowhere. She wonders whether there is a form to fill out.

To be listed as a Participant, the level for active contributors to group discussions, she asks one of the group's Leads. A Participant can propose agenda items and take part in async votes. WG Member, the level for sustained contributors who count toward quorum in working groups, follows a separate nomination process. It requires sustained participation over 3 months with contributions of code, specification text, reviews or documentation; nomination by an existing WG Member or Lead; and no objection from the Leads, Core Maintainers or Lead Maintainers within 7 days. For now, Aisha messages a Lead.